**Interpreting what a Zoom Team Chat user wants**

A developer who wants an integration to work out what a person means in a Zoom Team Chat message can give that job to a large language model. The model interprets the user's intent, and two kinds of follow-up are then available: calling Zoom APIs, or replying with rich message cards. This pattern is written up as the LLM Integration example, part of the team-chat skill in the partner-built Zoom plugin for Claude, which is published in the anthropics/knowledge-work-plugins repository on GitHub.